**Where `${user_config.*}` is rejected in a Claude Code plugin**

`${user_config.*}` references, which insert values saved from a plugin's `userConfig` prompts, are rejected in three fields: shell-form hook commands, monitor commands, and MCP `headersHelper`. A component that uses such a reference in one of these fields doesn't run and fails with an error. Claude Code refuses the substitution because each field's value is passed to a shell, and that shell would re-parse the substituted value.